**Advisor tool data retention facts**

The advisor tool (beta, Claude Platform), which runs a higher-intelligence advisor model for an executor model, is eligible for zero data retention (ZDR). Eligibility comes with a condition: restrictions apply to Covered Models. The advisor model's output is returned in the API response, and nothing is stored server-side after that response.